`Schema is too complex for compilation.` That message greets the developer of a construction site agent after adding tools for permits, crane bookings and deliveries. The first impulse is to break the agent into five services.

Splitting actually comes last. For structured outputs on the Claude API, a request that returns this error or hits the complexity limits has three remedies, tried in order:

1. Mark only critical tools as strict (`strict: true`, which holds a tool's input to its schema).
2. Simplify nested structures, flattening where possible.
3. Split many strict tools across separate requests or subagents.

An agent on `claude-opus-5-6` works through those three. On Claude 5.5 and earlier models, such as `claude-opus-5-5`, reducing optional parameters belongs on the list as well. If a valid schema keeps failing, Claude support can be contacted with the schema definition.